Keeping 40,000 microservices current means version migrations, dependency patches and test coverage work. Shifting that upkeep onto Claude so that engineers could ship faster was the goal behind one company's rollout of Claude Code across its engineering organization. That company was Mercado Libre, present in 18 countries and called Latin America's leading e-commerce and financial technology company in Anthropic's customer case study.